`/explore-data`, a skill in the data plugin of anthropics/knowledge-work-plugins, moves on to relationships and patterns after it has profiled individual columns. It looks for five kinds:

- **Foreign key candidates**: ID columns that might link to other tables
- **Hierarchies**: columns forming natural drill-down paths (country > state > city)
- **Correlations**: numeric columns that move together
- **Derived columns**: columns that appear to be computed from others
- **Redundant columns**: columns with identical or near-identical information